Yuki wrote forty lines of DOM code for a garden-planning widget: a loop that copies Claude's colors onto the root element, a toggle for a dark attribute, and a hand-built style tag for the typeface. Her reviewer asks whether all of it is needed.

The MCP Apps SDK, `@modelcontextprotocol/ext-apps`, provides three helpers for this work, each fed by a field of the `hostContext` object that Claude passes during `connect()`. `applyDocumentTheme(theme)` sets `<html data-theme>` and the root `color-scheme`, so `[data-theme="dark"]` selectors and `light-dark()` values resolve correctly. `applyHostStyleVariables(variables)` writes every entry of `styles.variables` onto `:root` as a CSS custom property. `applyHostFonts(fontCss)` injects the host's `@font-face` rules once, and the files load only if `_meta.ui.csp.resourceDomains` includes `https://assets.claude.ai`. Yuki still keeps `<meta name="color-scheme" content="light dark" />` in the head to cover the first paint.